**Q: Why did Yoodli pick Claude over other models? Was it price?**

Cost wasn't the deciding factor; conversational quality was. Derek Sessions, CTO of the AI sales roleplay company Yoodli, said in Anthropic's case study: "Claude felt the most human and realistic out of the box compared to other models we tested." The evaluation went beyond engineers. Yoodli's go-to-market team spent a lot of time testing the roleplays, and Sessions said it quickly became obvious which models produced the most realistic conversations. Sales leaders who reviewed roleplay transcripts and joined sessions themselves could also tell which model produced the most believable interactions. In several cases, customers chose Yoodli specifically because of the roleplay quality.